**Reading a user profile from the command line**

To see the stored details of a Claude API user profile from a shell, set `USER_PROFILE_ID` to the profile's ID and `ANTHROPIC_API_KEY` to your key, then run the request below. It needs no request body and sends two headers, one for the API version and one for bearer authentication.

```bash
curl https://api.anthropic.com/v1/user_profiles/$USER_PROFILE_ID \
    -H 'anthropic-version: 2026-10-21' \
    -H "Authorization: Bearer $ANTHROPIC_API_KEY"
```

This is a call to the beta Get User Profile endpoint, `GET /v1/user_profiles/{user_profile_id}`.